Keeping a support chatbot's knowledge correct involves reading and changing the links, text and Q&A it learns from, which Chatbase calls knowledge sources. Three tools read them: `chatbase_list_sources`, `chatbase_get_source` and `chatbase_get_sources_summary`. Three more change them: `chatbase_create_source`, `chatbase_update_source` and `chatbase_delete_source`, although deleting is not permitted until the user turns it on. Claude gets these six tools from the Chatbase MCP server listed in the Claude marketplace.